In the Compliance API, `deletion_not_run` marks a delete that could not run. It arrives in `error.details.error_code` on a 503 of type `overloaded_error`, and it comes from two calls:

```text
DELETE /v1/compliance/apps/projects/{project_id}
DELETE /v1/compliance/apps/chats/files/{claude_file_id}
```

The first applies to a project in the new projects experience, and the second to one of that project's files. Read the `x-should-retry` response header next. A value of `true` means retry with exponential backoff, and the condition can last for a while. A value of `false` means stop, because a retry returns the same response.